Developers on a data team have been summoning their Claude Code agent in Slack with a custom word, and on Monday a teammate claims the word is different now. Their admin, Sanjay, would rather check a record than scroll through chat history.

He filters the Compliance API feed for agent updates:

```
GET /v1/compliance/activities?activity_types[]=ccr_agent_updated
```

In a `ccr_agent_updated` record, `slack_alias` is the agent's Slack trigger word after the update. The field is present only when the update changed the trigger word, so the latest record for that `agent_id` carrying `slack_alias` shows the most recent change. Sanjay needs to keep "absent" and "empty" apart. An absent field means that update left the trigger word alone, while an empty value means the agent responds to bare "@Claude" mentions.